A database administrator at a mid-sized company has read about one dramatic speedup and asks whether it was a lucky outlier or something repeated at other customers. Anthropic's Caylent case study reports further engagements for Caylent Accelerate, the system in which Caylent runs specialized Claude agents through a migration pipeline. At a healthcare IT provider, Accelerate completed a database migration 73% faster. At a data services firm, the migration went 75.7% faster and saved 2,374 engineering hours. The case study presents these as the same pattern recurring, alongside its flagship Arborgold result of 90% fewer hours. The hours matter because translating stored procedures by hand takes roughly four hours each and requires engineers fluent in both the old and new platforms, a skill set the case study calls rare.